**Can we control how long Claude keeps our company's conversations?**

*We just moved our team to the Claude Enterprise plan. Is there a way to decide how long our chats stay stored, or is that out of our hands?*

Yes, you can decide this. The Claude Enterprise plan includes custom data retention controls, which let an organization manage how long Claude stores its conversation data (chats) and its project data. A retention period is the length of time data is kept after its last activity, and it can't be shorter than 30 days. Someone with the Primary Owner or Owner role has to set it. Keep in mind that data past its retention period is permanently deleted and cannot be recovered.